**Choosing between file-level control and a plain description**

Someone with no technical background can still teach Claude a workflow, because explaining the process in ordinary language is enough and Claude takes care of structuring and formatting it. This is creating a skill through conversation, one of the two ways to make Claude Skills. A person who wants complete control over how the skill is structured and implemented takes the other route and writes the files by hand.